**Letting Claude Code see the website it builds**

An engineer asked to build a website without a browser would probably not produce something that looks good, while one with a browser would refine it until it does. The same holds for Claude Code on frontend tasks. To give Claude that browser, install the tool the Claude Code team relies on whenever they touch web code: the Claude Code Chrome extension, downloadable for Chrome or Edge from code.claude.com/docs/en/chrome.